"Could not load AWS or Google Cloud credentials" is the Claude Code error topic for an expired or missing Google Cloud credential on Google Cloud's Agent Platform, or for AWS credentials that fail to load on the machine. Claude Code discards its cached credentials, retries up to two times, and then reports the error so the user can re-authenticate right away. Before v2.1.228, a failing Google Cloud credential was retried through the full retry budget before the error appeared.